**Developer API keys and Claude API access tokens in Managed Agents**

A Developer API key or a Claude API access token should not be given to an agent that uses async tools in Claude Managed Agents. Async tools let the agent call its tools from scripts, and a script can act with any credential that its calls can use. A script whose calls can use either of these credentials can confirm its own call. Managed Agents is in beta, with the header `managed-agents-2026-04-01`.